`computer_toolset_20260801` is what Claude Sonnet 5.5 expects as its computer tool on the Claude API and Google Cloud. On those two platforms the earlier `computer_20251124` type returns 400 `'claude-sonnet-5-5' does not support tool types: computer_20251124.` Amazon Bedrock differs, as it still accepts the earlier tool for Claude Sonnet 5.5.

```json
{"tools": [{"type": "computer_toolset_20260801"}]}
```